A second wave of agents that checks the first wave's findings, a critic that hunts for what the others missed, and work sequenced across several phases are quality patterns offered to the model in Anthropic's orchestration mode example for the Claude API. Alongside them are advice on sizing the fan-out to parallel subagents, the rule that the tool is opt-in, and the standing consent that holds while the session's orchestration mode is on. All of it is written in one place, the Workflow tool's description, and the mode's reminders merely point there.